# FAQ: Claude's Multilingual Support on Google Cloud and Other Platforms

**Are the two Google Cloud offerings the same for multilingual work?**
They differ in the APIs covered. Claude Models on Google Cloud (Anthropic managed) offers multilingual support through both the Messages API and Managed Agents. For Claude Models on Google Cloud (Google managed), the Messages API is the only one listed.

**Does one of them limit which models handle other languages?**
No. In both offerings, multilingual support, Claude's ability to process input and generate output in many languages, covers all models.

**Which other platforms match the Anthropic managed offering?**
The Claude API and Claude Platform on AWS do. On these three platforms, all models have multilingual support through the Messages API and through Managed Agents.

**Which platforms match the Google managed offering?**
Amazon Bedrock, Amazon Bedrock (bedrock-runtime) and Microsoft Foundry. Together with the Google managed offering, these make four platforms where multilingual support is available for all models through the Messages API and where Managed Agents has no availability entry.

**I use Managed Agents on the Anthropic managed offering. How do I enable Japanese?**
There is nothing to enable, because multilingual support is always on in Managed Agents. Submit Japanese text in its native script rather than in transliteration for the best results.

**Is this a beta feature on Google Cloud?**
No. The status of multilingual support is stable on both Google Cloud offerings, as it is on the other five platforms named above.